### `Glob` tool input and basic output (Python Agent SDK)

`Glob` is the Python Agent SDK tool that matches files against a glob pattern. It takes that pattern as the string `pattern`, plus an optional `path` for the directory to search in, which defaults to the current working directory. The output lists the matching paths in `filenames` and the search time in milliseconds in `durationMs`. `numFiles` is the number of paths returned, counted after any truncation.

```python
# Input
{
    "pattern": str,
    "path": str | None,  # defaults to cwd
}

# Excerpt of the output
{
    "durationMs": int,
    "numFiles": int,
    "filenames": list[str],
}
```